An empty or stale renewal register can be filled from two places once MCPs are connected. The first is the contract management system (CLM), searched for every agreement whose status is "Active" and that has a renewal date field. The second is DocuSign, searched for completed envelopes from the past 24 months whose metadata mentions "subscription", "renewal" or "auto-renew". Every match has its renewal mechanics pulled into the register. In Anthropic's claude-for-legal repository, this scan is Mode 3 of the commercial-legal plugin's renewal-tracker skill.